# Worked example: a lead-finder chat summary

The output template of the lead-finder skill, part of Anthropic's Small Business plugin, illustrates its chat summary with made-up companies. The summary opens with the company count ("Prospect list — 47 companies") and one sentence on what the customer profile turned out to be. A list headed "Start with these" follows. It is meant to hold ten prospects, the number the template says an owner will actually read before judging the list. Two sample entries:

```
2. **Corwin & Bay Management** — 9 buildings, 11 mi · Hired a Facilities
   Manager, posted Apr 2. Shares a tenant with your customer Alder Street
   Partners — possible warm intro.
   Marcus Ilo, Operations Director · email inferred, not verified

3. **Fairmount Commercial** — 4 buildings, 23 mi · Opened their second
   location in February.
   Contact unknown — general office line only
```

Entry 2 carries details that have matching columns in the attached XLSX file. "Why now" holds a one-sentence dated signal, "Warm path" holds a shared customer or connection, "Contact route" holds an email, phone number or the path to find one, and "Signal source" says where the trigger came from, linked where possible.

Both entries state contact confidence, which every contact row must carry. "Inferred" means constructed from a pattern such as a standard email format, "unknown" means no route was found, and "verified" means a source confirms the address or number.

Fairmount stays on the list with its contact honestly marked unknown, because the owner may already know the company.

The closing "About this list" block reports that the example was built from 340 customers, restates the profile briefly, and says it was sourced via web research (Apollo, the alternative, was not connected). It adds that 47 companies met the bar and 61 more were cut for weak fit.